**Q: A teammate types `/settings` in Claude Code and I type `/config`. I think they're the same command. Correct?**

Correct. Claude Code 2.0.71 added `/settings` as an alias for `/config`, so both names run the same command. That release also put a new toggle in `/config` that enables or disables prompt suggestions.

If your team runs Claude Code through Amazon Bedrock, 2.0.71 included one more relevant change. The `ANTHROPIC_BEDROCK_BASE_URL` environment variable became respected for token counting and for inference profile listing, so those two operations use the value you set from that version on.